How should a bus-tour operator lay out what its guide-briefing agent knows about forty towns? The first draft concatenates everything into a single document of roughly 250KB for the agent to keep between runs.

That document would not fit as one memory. In Claude Managed Agents, a memory store (public beta) holds text documents that persist across sessions, and each document, called a memory, is one text file addressed by its `path` with a limit of 100KB. The recommended design is many small files, so one file per town suits the store well. With the Python SDK, the store ID is the first positional argument:

```python
client.beta.memory_stores.memories.create(
    store.id,
    path="/salzburg.md",
    content="Coaches park north of the river. Walking loop takes two hours.",
)
```

Creating a memory at a `path` that is already taken returns `409`.